# Briefing: results that Carvana reported from Claude Tag

**Subject.** Claude Tag is an AI agent that Carvana, the online car retailer, placed in its Slack channels to investigate production alerts and reported issues. All figures below come from Anthropic's Carvana case study, which notes that Claude Tag defaulted to the Opus 5 model.

**Result 1: 56% fewer alerts.** This figure applies to Carvana's retail science channel. Alert volume fell because Claude Tag helped teams deal with recurring root causes, where previously the same alerts had been cleared repeatedly. In that channel, alerts arrive already investigated, and engineers ask Claude Tag to open a pull request directly from its analysis.

**Result 2: 65% less time to an answer.** This figure applies to the wholesale platform team and its issue and alert triage. Claude Tag reviewed tickets, build history and code itself, material that an engineer would earlier have searched more manually. During a two-week test in the team's intake and alert channels, it had read-only access to those resources.

**Result 3: more issues raised.** The third change has no percentage attached. Carvana staff filed issues before Claude Tag arrived, but they raised far more afterward. The reason given is that they knew Claude Tag would pick up each one and carry it toward a fix.

**Reading the numbers.** The two percentages measure different things and belong to different groups. The 56% counts alerts in one channel, while the 65% measures time to an answer on one team. Neither is a company-wide figure. The rise in issues concerns reports that people chose to raise, which are separate from the alerts counted in the retail science channel.